To be sure a stricter network configuration governs all of an agent's work on Claude Managed Agents (beta), take two steps after editing the environment: start new sessions, and stop those that began before the edit. Updating the environment alone isn't sufficient, because the earlier, wider limits can stay in force for an already running session right up to the point where it ends.